Who else relies on the certificate authority (CA) of the install you plan to remove from a Claude Enterprise MCP tunnel? Answer that first by visiting each install of the tunnel stack: Docker Compose installs through their own deployment directories, Helm installs through their own names and cluster contexts. Installs that are stopped count, and so do installs sharing a cluster or host. The value to print and write down for each one is its CA fingerprint.